**One of my hillclimb metrics counts mistakes, so a drop is good news. The report's delta colours treat the drop as a regression, though. Is there a way to flip that without negating my scores?**

Yes, set the direction on the metric. In the hillclimb/v2 `state.json` schema, a `Metric` (one grading criterion) accepts an optional `better` field whose value is `"higher"` or `"lower"`. That field drives how deltas, the differences in score, are coloured in `report.html`. The default is `"higher"`, which explains what you are seeing. Mark the mistake count like this:

```json
{ "id": "mistakes", "kind": "float", "better": "lower" }
```

Metrics where a larger score is the goal can omit `better` entirely.